Claude 3D Builds (beta; Pro, Max, and Ultra plans) imports existing designs in two ways. A STEP, STL, 3MF, or OBJ file can be dragged onto an open design. Any of those, or a DXF or SVG file, can be attached in a chat with the message "Open this in a 3D Builds artifact." STEP files can be up to 400 MB, though large files are slow. Other computer-aided design (CAD) formats can't be opened, so export a STEP file from the CAD program first.